**A hook that never fires in Cowork**

Sofia, a developer-experience lead, added a hook, an `env` entry, and the permission rule `Bash(npm *)` to her team's policy in Claude apps gateway, the self-hosted service that delivers managed settings by group. Terminal users got all three. A product manager working in Claude Desktop's Cowork saw no change.

That outcome is expected. From a policy's `cli` or `code` block, Claude Desktop receives the model allowlist, disabled tools, and egress allowlist through `/user/bootstrap`. The block's remaining keys, including hooks, `env`, and scoped permission rules, reach clients that sign in through `/login`. When they sit under `code`, they also reach the Code tab's session in Claude Desktop, provided the conditions for the Code tab hold.

Cowork and Chat sessions never get these keys. Sofia can place the settings under `code` to cover Code tab users, but that won't affect the product manager's Cowork session.